Renée manages a five-person translation agency and wants to try Claude in Slack without committing much money. Midway through setup she reaches a payment screen and wants to know how little she can put in, and when the card gets charged.

This is Step 3 of Claude Tag setup, Buy usage credits. Claude Tag is Claude working in Slack channels on Team and Enterprise plans, and its channel messages and tool actions draw from the organization's usage balance. To load credits, Renée types an amount of $5 or more and confirms the total. Pressing `Buy now` charges her saved card.

She can also skip the step and fund later from the Usage page, though Claude Tag stays silent in channels until the balance is funded.